Creating, inspecting, revising and exporting EasyGerber circuit boards, along with explicitly deleting them, are operations that the EasyGerber plugin's marketplace listing says Claude can perform using EasyGerber's remote MCP (Model Context Protocol) tools. Submitting feedback to EasyGerber is also covered when the user requests it, and board work and bug reports are among the stated uses. The part of the plugin described as providing these operations is the component named easygerber.